Spotting that one account appears in two of a prospect's files requires seeing both files' contents, and a subagent given a single file path cannot do that. Cross-file duplicate detection is therefore not delegated, and neither is building the one consolidated view of the prospect's accounts. Both stay with the Claude session that dispatched the `claude-for-financial-advisors:statement-extract` subagents, working from the records they return. That division of labor is set by prospect-intake, a skill in Anthropic's Claude for Financial Advisors plugin.